Creating new features and applications with simple commands, setting up servers and configuring systems, keeping track of project details and technical specifications, and finding one's way through a complex repository are four kinds of work grouped under one Claude extension. That extension is Desktop Commander, and its marketplace listing labels the four uses as building from scratch, managing development environments (which also includes handling processes), managing context and documentation, and exploring existing codebases and projects.